A release of the validate-plugins action in `anthropics/claude-plugins-community` is cut in five steps:

1. Merge the changes to `main`.
2. Note the SHA of the merge commit with `git rev-parse HEAD`.
3. Tag that SHA.
4. Update the "current SHA" line in the usage block of the README.
5. Open PRs against the consuming repos that bump their pinned SHA.

The action itself is a composite GitHub Action that provides CI validation for Claude plugin marketplace repositories.